# What a plugin creation request contains, and what comes from the files

In the Plugins API, which only Claude Enterprise organizations can use, one call turns a set of files into a published plugin. `POST /v1/organizations/plugins` creates an organization-owned plugin together with its first version. That version becomes the served version, meaning the one that members receive. The call needs an Enterprise Admin API key with the `write:plugins` scope, the upload has to satisfy the API's upload requirements, and the response is the plugin object.

The request is `multipart/form-data` and has three fields. `files[]` carries the content, either as a single `.zip` or `.plugin` archive or as one part per file. `marketplace_id` is optional and names an organization-owned `manual` marketplace. Without it, the plugin goes to the organization's library marketplace, which is created the first time it is used. `release_notes` is also optional. It holds up to 5,000 characters, appears in claude.ai's version history, and is returned on the version.

None of those fields names or describes the plugin. The values of `name`, `display_name`, `description` and `manifest_version` are taken from the uploaded files.

The manifest therefore has to be found. When files travel as separate parts, each part's file name sets its path within the plugin, so the manifest must be named `.claude-plugin/plugin.json`. A part called only `plugin.json` is not found. If a client cannot set paths, it should send one archive.

The response does not carry a scan verdict. With content scanning on, it contains:

```json
"content_scan": { "status": "processing", "assessment": null, "reason": null }
```

The verdict arrives asynchronously.